Where should the code for a Zoom video session run in a web app? On the client side, in every framework. That requirement belongs to `@zoom/videosdk`, the Zoom Video SDK for web, and all framework integrations need to account for it. It is stated in the framework-integrations guide of the video-sdk skill, part of the partner-built Zoom plugin that Anthropic's knowledge-work-plugins repository contains.